On the cloud server that runs a theatre's box-office email sorter, the attached role has exactly the permissions the team planned. Even so, the Java service gets 403 responses from Claude. Months earlier, someone configured a shared AWS profile on that machine for a one-off task and left it there.

The order of the credential chain explains this. A Claude Platform on AWS client, here built with `AwsBackend.fromEnv()`, looks at explicit constructor arguments first and the environment variables `AWS_ACCESS_KEY_ID`, `AWS_SECRET_ACCESS_KEY` and `AWS_SESSION_TOKEN` second. The shared profile ranks third, and an assumed role or instance metadata ranks last. The leftover profile therefore outranks the server's instance role, and a principal missing an IAM action is one cause of a 403. To use the role, the team clears the higher-ranked sources, including that profile. A wrong `workspace_id` is the other cause to check.